`client.beta().organization().federation().rules().workspaces()` is a beta resource in the Anthropic Rust SDK for the workspaces that belong to one federation rule. It has three methods. `list` sends a GET and `add` sends a POST to `/v1/organizations/federation_rules/{federation_rule_id}/workspaces`. `remove` sends a DELETE to the same path with `/{workspace_id}` appended. The return types, available after awaiting each call, are shown here:

```text
list(WorkspaceListParams)      -> Page<BetaFederationRuleWorkspace>
add(WorkspaceAddParams)        -> BetaFederationRuleWorkspace
remove(WorkspaceRemoveParams)  -> WorkspaceRemoveResponse
```